**IP allowlist and Safety Cases API message reads**

An organization's IP allowlist applies to Safety Cases API message reads on Claude Platform. A message read is a request to read a flagged message, and if your organization has an allowlist, that request must come from an address on it. Include this check when a read returns 403, alongside confirming that you sent an access token for flagged messages with the `flagged_messages:read` scope and the admin role.